Thirty minutes of analysis on liability caps is wasted if the agreement already contains a term the team treats as its deal-breaker, for example one giving the vendor rights to use customer data for training. On that reasoning, finding the team's deal-breaker ends the detailed review, and the finding goes at the very top of the memo. Claude receives this early-stop instruction from vendor-agreement-review, a skill in Anthropic's Commercial Counsel plugin.